**Outlook and PowerPoint too, or just Excel?**

*Which Claude for Microsoft 365 apps are covered by the non-beta Compliance API local session endpoints?*

Four apps: Excel, PowerPoint, Word, and Outlook. On September 24, 2026, the Compliance API local session endpoints, which cover sessions on users' machines, left beta for Claude for Microsoft 365 sessions in all four. You can recognize these sessions by the `product_surface` field, whose value begins with `office_agents`. Since that string is a prefix shared by several values, test whether the value starts with `office_agents` instead of comparing for equality. The announcement was scoped to those Microsoft 365 sessions, so don't read it as covering local sessions with other `product_surface` values.